**Questions from a team running Claude on several clouds**

*We replay thinking blocks and sometimes rewrite old messages. Which models reject that?*
The preserved-thinking (history-editing) check returns a 400 saying a thinking block "is bound to a different conversation" when the system prompt, tools or an earlier message changed. No account is exempt on Claude Fable 5.2, Claude Mythos 5.2, Claude Opus 5.6 or Claude Sonnet 5.6. For Claude Mythos 5.1, the same holds on the Claude API, Vertex and Foundry.

*And Claude Fable 5.1, Claude Opus 5.5, or Claude Mythos 5.1 elsewhere?*
There the outcome depends on `thinking.block_binding.prefix_mismatch_behavior`. With `"error"`, the 400 is certain. With the field unset, it is possible. On Bedrock and Vertex, that possible 400 covers accounts and projects whose first use of Claude there was on or after August 31, 2026; older ones might or might not see it.

*Our Bedrock account is older than that. Can we skip the work?*
No. An old account can still receive the error, and the fix takes the same effort whatever the account's age.

*Can the API discard the failing blocks for us?*
Yes, as a recovery step. Resend with the beta header and the setting:

```
anthropic-beta: thinking-binding-controls-2026-08-01
thinking.block_binding.prefix_mismatch_behavior: "drop_block"
```

The header is required. A request carrying the field alone fails with a different 400 whose message ends `block_binding: Extra inputs are not permitted`.

*Does that beta work everywhere we deploy?*
It is offered on the Claude API, Claude Platform on AWS, Bedrock and Vertex. Foundry availability is unconfirmed, so a Foundry deployment should be ready to remove thinking blocks itself.